**Q: Which data pulls go into an S&P Global Corp Dev tear sheet?**

The Corporate Development (Corp Dev) reference of the S&P Global tear-sheet skill, in Anthropic's financial-services repository, lays out six queries about the acquisition target:

1. Target profile
2. Financials
3. Segments and customers
4. Relationships and competitive landscape
5. Valuation and peers
6. Ownership, data permitting

These six are a starting point. The reference tells Claude to break the queries apart and follow up if the results come back incomplete. The sixth query is conditional, since the ownership snapshot depends on data being available for the company.